**Q: I'm new to Claude Tag. If I read a Bundle's repositories through the API, that's the complete picture of its GitHub access, isn't it?**

Not necessarily, because two kinds of access are left out. Get Bundle Repositories in Anthropic's beta Organization API returns the GitHub repositories that a Bundle grants Claude write access or read-only access to, identified by their current names:

```
GET /v1/organizations/claude_tag/bundles/{bundle_id}/repositories
```

The response does not include access to a personal account's repositories, and it does not include access that Claude's GitHub App cannot use now. A Bundle can therefore hold repository access that this read never shows, and a repository missing from the response may fall into one of those two groups.